**I'm scripting agent creation for Claude Managed Agents in bash. What does the request look like, headers included, for an agent on `claude-opus-5-6` with `bash` and both web tools disabled?**

Put the four headers in an array, then post the agent definition to `/v1/agents`:

```bash
HEADERS=(
  -H "Content-Type: application/json"
  -H "x-api-key: $ANTHROPIC_API_KEY"
  -H "anthropic-version: 2026-10-21"
  -H "anthropic-beta: managed-agents-2026-04-01"
)

curl -X POST https://api.anthropic.com/v1/agents \
  "${HEADERS[@]}" \
  -d '{
    "name": "Restricted Agent",
    "model": "claude-opus-5-6",
    "tools": [
      {
        "type": "agent_toolset_20260401",
        "default_config": { "enabled": true, "permission_policy": { "type": "auto" } },
        "configs": [
          { "name": "bash", "enabled": false },
          { "name": "web_fetch", "enabled": false },
          { "name": "web_search", "enabled": false }
        ]
      }
    ]
  }'
```

`agent_toolset_20260401` is the built-in toolset. Its `default_config` enables the tools, and `configs` turns three of them off by name. The `auto` permission policy lets a tool call pause for approval, so answer `deny` on unattended runs and never `allow` every paused call.